What the `rfq-to-quote` skill can do at its design step depends on the geometry that a customer's package really contains. The claude-for-manufacturing plugin settles this at intake, line by line, by reading the package without building anything. Each line gets one of five labels, `C2`, `C1`, `B`, `A` or `none`, and the contract forbids relabelling a line to a path that does not match its contents. The label is stored in the intake form's required `geometry_path` field.